An IT administrator has built several similar tools for staff accounts: one searches, one creates, one fetches details. He wants each description to say when it is the right choice and what failures to expect.

The mcp-builder skill's Python MCP Server Implementation Guide, in Anthropic's anthropics/skills repository, models this in its sample `search_users` docstring. Under Examples, "Use when" lines map plain requests to parameter values, and "Don't use when" lines name the sibling tool to use:

```
- Use when: "Find all marketing team members" -> params with query="team:marketing"
- Don't use when: You need to create a user (use example_create_user instead)
```

Under Error Handling, it notes that the Pydantic model handles input validation errors. It then lists the messages returned: "Error: Rate limit exceeded" for status 429, "Error: Invalid API authentication" for an invalid API key (401), and "No users found matching 'query'" when nothing matches.